**Part 3 of the legal-clinic cold-start interview, in order**

The `/legal-clinic:cold-start-interview` skill sets up Anthropic's legal-clinic plugin (GitHub repository anthropics/claude-for-legal) for a law school clinic. Its third part, budgeted at 2-3 minutes, follows a fixed sequence.

**First comes the supervision style.** The professor chooses among a formal review queue, configurable flags with informal review, and lighter-touch supervision. The skill says that no answer is the right one. What suits a clinic depends on how experienced the students are, the caseload and the professor's current way of supervising. Editing CLAUDE.md, the configuration file, changes the choice afterward.

**Second, flag triggers are captured where they apply.** This step is for professors who picked the formal queue or configurable flags. The skill asks whether court filings should always raise a flag, whether any deadline mention should, and whether topics such as domestic violence, immigration status or criminal exposure should.

**Third is the pedagogy dial.** Once supervision is recorded, the skill asks "How much should the skills do?" and calls this the most important setting. The options are Guide, Assist and Teach. The practice profile stores the answer as `pedagogy_default: assist | guide | teach`, with `guide` used when the supervisor makes no pick.

**Fourth, a practice-area guide is offered.** The command `/legal-clinic:build-guide` takes 5-10 minutes and tailors intake questions, per-document pedagogy overrides and review gates. It is also how the dial gets set per document type later.

**The guide itself waits until the interview closes.** Claude is told to note the supervisor's interest, complete the profile, and only then offer the handoff, without running the command inline. In the meantime the skills apply the pedagogy default and flag all client-facing material for the supervisor's review.